Not every Claude Enterprise organization can extend Claude's GitHub access by adding a repository to a Claude Tag Bundle, the object that can grant that access wherever it is attached in Slack. A pipeline built on the beta Claude Tag API to grant a team's repositories depends on the organization being allowed to add them. The organizations that lack this ability are called organizations with restricted changes.